A Spanish conversation-practice app on Claude Fable 5.1 attaches "correct only one mistake" to each learner message and removes it before the next request. It also overwrites a running vocabulary list at the end of the conversation on every turn.

Both habits change messages that were already sent. Under preserved thinking, each `thinking` block on Claude Fable 5.1 is valid only while the system prompt, tools and messages before it still match, so the blocks after these edits fail the check.

A per-turn reminder injected and then stripped, and tail state re-rendered every turn, are Tier 2 (Fixable) causes with a one-time fix. Apply the append-only recipe, which means changing nothing already sent. The reminder is no longer stripped afterward. The vocabulary list, which is tail state, is appended as new turns rather than rewritten in place.